**Q: If I connect several MCP servers to a Claude Agent SDK agent, does every tool schema get sent with every request? That's how I remember it working.**

Not by default. Definitions for core built-in tools, such as Bash, Read and Edit, load in every request. MCP tools and the other built-in tools load on demand, because tool search defers them by default. Tool search is the mechanism behind the `ToolSearch` tool, which finds and loads tools dynamically instead of preloading all of them.

There is an exception: in certain tool search configuration cases, every tool schema loads upfront instead. If your definitions seem to be taking more of the context window than expected, check whether one of those cases applies to your setup.